**Q: My understanding is that the Claude Agent SDK is a separate product, unrelated to the Claude Code SDK. Correct?**

No. The Claude Agent SDK is the Claude Code SDK under a new name. The Claude Code 2.0.0 changelog entry reads: "SDK: The Claude Code SDK is now the Claude Agent SDK."

Version 2.0.0 made a few other changes that developers may notice. It added the `--agents` flag for adding subagents dynamically, and it removed the `claude config` command, which the changelog describes as "unshipped." In the interface, the Tab key became the toggle for thinking, and that choice was sticky across sessions, meaning it carried over from one session to the next.